**Q:** My Zoom Video SDK for Web app listens for `peer-video-state-change`, so I figured that covers everyone's video, including people who were already on camera before I joined. Does it?

**A:** It doesn't. According to the video-rendering guide in the partner-built Zoom plugin for Claude, listening to `peer-video-state-change` is required for remote video, but an app that joins mid-session receives no such events for participants whose video was already on. You must render those manually. The guide waits 500 ms for the participant list to populate, then loops over it:

```javascript
await new Promise(resolve => setTimeout(resolve, 500));

const participants = client.getAllUser();
const currentUserId = client.getCurrentUserInfo().userId;

for (const participant of participants) {
  if (participant.userId === currentUserId) continue;

  if (participant.bVideoOn) {
    const element = await stream.attachVideo(
      participant.userId,
      VideoQuality.Video_360P
    );
    const container = document.getElementById(`video-${participant.userId}`);
    if (container) {
      container.appendChild(element);
    }
  }
}
```